# Questions and answers on the limits of Anthropic's BAA

**Which services can a Business Associate Agreement (BAA) with Anthropic cover?**
Anthropic's BAA covers its HIPAA-ready commercial services. Examples are Claude Enterprise plans, Claude in Microsoft Foundry and use of the first-party API.

**Does a customer keep every feature once the BAA is in place?**
No. Being a customer of a HIPAA-ready service brings certain configuration requirements, plus limitations on the features and integrations that are available.

**Can an organization combine zero data retention (ZDR) with Covered Models?**
Not without express authorization from Anthropic for that organization. The models Anthropic classes as Covered Models require data to be retained for 30 days, so enabling ZDR makes them unavailable. The same rule holds for Claude Code, which can't use Covered Models while the organization has ZDR for Claude Code, again unless Anthropic has expressly authorized it.

**If Claude creates a file or runs code in Claude Enterprise, is that covered?**
Yes, under versions of the BAA accepted after December 2, 2025, file creation and code execution is covered as an Eligible Service, which is the agreement's term for a covered feature. Two things are carved out: network access and use of external websites.

**Are artifacts treated the same way everywhere?**
Location decides it. Artifacts in Claude Enterprise chat are Eligible Services under versions of the BAA accepted after December 2, 2025. Three kinds are not covered, even when members of the organization can access them: published artifact pages, artifacts in Cowork (local mode), and artifacts in Claude Code (local mode). Local mode refers to a session that runs on a member's own computer.